With the code execution tool on Claude Platform, Claude can run both Python code and Bash code, and the place where either one executes is the same kind of environment: a sandboxed container. The choice of language does not change this. A Python script that parses a file is sandboxed, and so is a Bash command that lists a directory.